The canary in the code-modernization plugin's `modernize-transform` command is a deliberate, temporary break that shows the tests on a rewritten module can fail. Claude is told to alter the new code in one small way that matters, such as changing a rounding mode, shifting a threshold by one or flipping a comparison, then confirm that at least one test goes red and restore the code. The outcome is recorded in the notes in this form:

```
Canary: <the change> → <N> tests failed
```

If nothing failed, the tests do not pin the behavior, and they must be strengthened before work continues.